Tomás has just inherited a repository and wants to write down what a coding assistant should know about it. He has a blank Markdown file and no idea how to divide up the content.

Anthropic's guide "Scaling agentic coding across your organization" gives a layout in its appendix. The example project-level CLAUDE.md there, written for a sample project, is organized under four Markdown headings:

```markdown
# Project Feline - Cloud Task Scheduler

## Development Environment
## Claude Code Guidelines
## Architecture Notes
## Current Sprint Focus
```

In the sample, each heading holds a different kind of information. The first covers tooling and setup, the second lists rules for Claude Code, the third records design facts and constraints, and the fourth describes what the team is building now. Each has three or four short bullets beneath it. Tomás can copy the four headings and replace the sample project's bullets with his own.